**Test & Validate stage of the plugin-dev workflow**

Test & Validate is the final stage in the development workflow of plugin-dev, Anthropic's toolkit for Claude Code plugins. It uses three utilities from the hook-development skill: `validate-hook-schema.sh`, `test-hook.sh` and `hook-linter.sh`. The toolkit shows them run this way:

```bash
# Validate hooks.json structure
./validate-hook-schema.sh hooks/hooks.json

# Test hooks before deployment
./test-hook.sh my-hook.sh test-input.json

# Lint hook scripts for best practices
./hook-linter.sh my-hook.sh
```